`/reload-skills` is the Claude Code command that re-sends the full skill list to Claude. That makes it the way to get skills back after compaction of a conversation. Claude Code 2.1.299, released October 14, 2026, improved the command so that it says this about itself.

```
/reload-skills
```